**`us-west-2` and `ap-southeast-2` as targets for regional Claude calls**

`us-west-2` is an AWS region covered by the `us.` model ID prefix, and `ap-southeast-2` is one covered by the `au.` prefix, which stands for Australia. The pairing matters for Claude on Amazon Bedrock's `bedrock-runtime` endpoint, where a regional (CRIS) request has to be sent to a region that its prefix covers. An ID such as `us.anthropic.claude-opus-4-6-v1` therefore works with a client set to `us-west-2`. The prefix must also be one that the chosen model takes.